A customer support bot rewrites its system prompt on each turn to insert the latest order status. It was built on Claude Opus 5.5. After the move to Claude Fable 5.2, first messages succeed but follow-up turns return a 400 error.

Each request to Claude Fable 5.2 gets a prefix check. The check fails when code changes `system`, `tools` or earlier messages in the middle of a conversation and then sends thinking blocks back. Thinking blocks carry the model's reasoning from earlier turns. A failed check means a 400 error for that request.

The bot meets both conditions: it edits `system` between turns, and it returns the earlier thinking blocks. The fix is to leave `system`, `tools` and past messages untouched during a conversation, and to put the fresh order status in the newest message. Test for failing requests before switching production traffic.